Before writing any request code, the developer of a sign-making shop's job-costing tool is sketching which values to pull from vinyl suppliers' bills, and hesitates over how to type the billing date.

Anthropic's invoice example for structured outputs, the Claude API feature that makes Claude's response follow a JSON schema, gives a starting point. In Python, its Pydantic `Invoice` model has five fields:

```python
from pydantic import BaseModel


class LineItem(BaseModel):
    description: str
    quantity: float
    unit_price: float


class Invoice(BaseModel):
    invoice_number: str
    date: str
    total_amount: float
    line_items: list[LineItem]
    customer_name: str
```

The date is a plain string, declared as `date: str`. The invoice number and customer name are strings too, the total is a `float`, and the items form a list of `LineItem` records. The example passes this class as `output_format` to the Anthropic Python SDK's `client.messages.parse()` with `claude-opus-5-6`.